**Q: I went hunting through docs.aws.amazon.com for Bedrock cost information and gave up. As far as I can tell, AWS keeps pricing out of its technical docs entirely. Correct?**

No, AWS's documentation does cover it. The Amazon Bedrock user guide includes the Bedrock pricing guide, and its address is https://docs.aws.amazon.com/bedrock/latest/userguide/bedrock-pricing.html. This is the AWS pricing documentation to read if you use Claude models on Amazon Bedrock through the `bedrock-runtime` endpoint, meaning the `InvokeModel` and `Converse` APIs. Don't confuse it with the Amazon Bedrock pricing page, a separate AWS resource at https://aws.amazon.com/bedrock/pricing/. For Anthropic's own pricing details, look for "Cloud platform pricing" in the Claude Platform documentation.